Marcus always launches Claude from the top of his company's monorepo. Partway through a session, he notices instructions from a retired billing service and from another team's package turning up in context, though he never works in either.

That happens because, in Claude Code, a session started at the repository root can load each subdirectory's `CLAUDE.md` instruction file on demand. The `claudeMdExcludes` setting stops it: it lists files by path or glob pattern, and Claude Code skips them so they never load. Marcus adds the other team's package to a settings file:

```json
{
  "claudeMdExcludes": [
    "**/packages/web/**"
  ]
}
```

He adds a similar pattern for the retired service. The setting is intended for directories a person never works in, such as other teams' packages, legacy code, or vendored subtrees.